**A colleague swears fallback credit carries over to Claude Fable 5.2 on Amazon Bedrock because "it's the same model." Is he right?**

The docs don't back him up. Anthropic's documentation lists neither Claude Fable 5.2 nor Claude Mythos 5.2 on Bedrock for fallback credit, so leave it out of your plans there. Mid-conversation tool changes are in the same position: neither model is listed for them on Bedrock.

The model name doesn't decide this, because availability depends on the platform and, here, on the endpoint. Bedrock serves both models on `bedrock-runtime` only. If your application depends on fallback credit or on changing tools during a conversation, look to the first-party Claude API surface or choose another approach.